Code that reads only the first `tool_use` block of a Claude Messages API response has to account for parallel tool use, where one response calls several tools at once. A developer who wants no more than a single call per turn can request that limit by passing this argument to `client.messages.create` in the Python SDK:

```python
tool_choice={"type": "auto", "disable_parallel_tool_use": True}
```

The field that sets the limit is `disable_parallel_tool_use`.